Marcus, a product manager, finished installing a morning summary agent and realized that nothing had asked him which channels to read or how long the message should be.

In the Daily brief quickstart from anthropics/claude-quickstarts, those choices live in `/preferences.md`, which the agent reads at the start of every run from a `preferences` memory store that it cannot edit. `ant apply` creates that store but not the file, so Marcus has to supply it:

```bash
cp preferences.example.md preferences.md
scripts/seed-preferences.sh preferences.md
```

Between the two commands he fills in who he is, his channel IDs, the repositories, the destination channel and the length cap. When he later wants another repository covered, editing the local copy is only half the job. He changes the file, seeds it again with the same script, and the edit takes effect on the next run.